For a throwaway prototype that turns hiking GPS logs into elevation charts, a student wants the agent to run start to finish with nobody clicking through permission prompts.

Claude Managed Agents (beta) pauses with a `session.status_idle` event whose `stop_reason.type` is `requires_action`, and `stop_reason.event_ids` lists the waiting calls. This Python loop approves each one and exits on `end_turn`:

```python
with client.beta.sessions.events.stream(session.id) as stream:
    for event in stream:
        if event.type == "session.status_idle" and (stop_reason := event.stop_reason):
            match stop_reason.type:
                case "requires_action":
                    for event_id in stop_reason.event_ids:
                        client.beta.sessions.events.send(
                            session.id,
                            events=[
                                {
                                    "type": "user.tool_confirmation",
                                    "tool_use_id": event_id,
                                    "result": "allow",
                                },
                            ],
                        )
                case "end_turn":
                    break
```

Use it only in a session that has no custom tools and doesn't run in a self-hosted sandbox. The loop also reacts only after the session goes idle. With workflow runs open or async tools, a call can wait while the session stays `running`, so answer the tool call event directly there.